**How to start a local Cowork project in Claude Desktop and keep disk space under control**

Two Claude Desktop releases from June 2026, v1.11187.4 (2026-06-05) and v1.11847.5 (2026-06-09), added the Cowork features used in these steps. Older builds lack them.

1. **Heed the disk warning.** Cowork downloads files that it needs in order to run. Version 1.11187.4 added a low-disk-space warning ahead of that download. If you see it, make room on the disk first.

2. **Check the folder that New project offers.** In v1.11187.4 the New project folder picker changed its default to the Claude data folder, `~/Claude/Projects`. It had previously defaulted to `~/Documents`. Confirm the location before you create the project, particularly if you are used to the old starting point.

3. **Adjust effort and thinking as you work.** The same release added effort and thinking controls inside the session. They were introduced for local Cowork projects.

4. **Reclaim space by hand when you need it.** Open Help > Troubleshooting and choose "Free Up Cowork Disk Space". This option arrived in v1.11847.5.

5. **Expect some cleanup to happen without you.** Version 1.11847.5 also made Cowork clear caches and old temporary files automatically when its workspace disk runs low.

The two disk features apply at different moments. The warning from v1.11187.4 comes before Cowork's download of required files, while the automatic cleanup from v1.11847.5 is triggered by low space on the workspace disk.